**Telling a proxy problem from a saved conversation problem**

To learn whether a repeating system message placement error in Claude Code comes from the saved conversation, start fresh with `/clear`. When the new conversation fails too, the request path is responsible. For a setup that routes through a proxy or gateway set in `ANTHROPIC_BASE_URL` and fails on each turn, try connecting with the proxy out of the way to confirm it as the origin, then pass the error to its operator. These steps apply to the 400 message `role 'system' must precede an 'assistant' message`.